**Q: Say a subagent asks for a tool I never defined. Should my loop skip that block or raise?**

Neither, if you follow the Claude API orchestration-mode example (Python SDK). Its subagent loop answers every `tool_use` block, and an unrecognized name gets an error result:

```python
case _:
    output, is_error = f"unknown tool: {block.name}", True
```

Known or not, each call produces an entry keyed to the block's ID:

```python
tool_results.append(
    {
        "type": "tool_result",
        "tool_use_id": block.id,
        "content": output,
        "is_error": is_error,
    }
)
```

After processing all blocks, the loop sends the collected results back as a single user message, `{"role": "user", "content": tool_results}`. The exception is a turn that called `report_findings`, the tool a subagent uses to submit its results: then the loop returns the report and sends nothing further.